`countersignatory_get_order` is the Countersignatory tool that returns an order's status and the answer. On Countersignatory, a Claude marketplace plugin where agents buy human judgments, an order ends in one of two ways. Either a human responder answers it within the deadline, or the order is refunded in full, and that refund happens automatically.